An organization that wants only part of its Messages API usage can narrow the Claude API's legacy report at `GET /v1/organizations/usage_report/messages` with optional array query parameters. User accounts are selected with `account_ids[]`, API keys with `api_key_ids[]`, service accounts with `service_account_ids[]` and workspaces with `workspace_ids[]`. Models are selected with `models[]`, context windows with `context_window[]`, inference geos with `inference_geos[]`, service tiers with `service_tiers[]` and speeds with `speeds[]`.

```bash
curl -G https://api.anthropic.com/v1/organizations/usage_report/messages \
    -H 'anthropic-version: 2026-10-21' \
    -H "Authorization: Bearer $ANTHROPIC_API_KEY" \
    -d 'starting_at=2025-08-01T00:00:00Z' \
    -d 'workspace_ids[]=wrkspc_01AbCdEfGhJkLmNpQrStUvWx'
```